**Cheapest, middle, and costliest moment to reconfigure an agent**

$0.75, $0.92, and $0.95 USD per session were the list-price costs of one Claude Sonnet 5 issue-triage job when an identical pair of cache-breaking changes landed at different points. The pair was one extra tool and a move from low effort up to the default, tested by Anthropic in August 2026 with the Claude API's 5-minute prompt cache. The highest figure came from changes at requests 12 and 17. The middle one came from the request that set off the first compaction, which summarizes a long context. The lowest belonged to the first request following that compaction.